**Didn't Sentry swap out its Seer debugging agent for one built on Claude Managed Agents?**

No. According to Anthropic, Sentry paired the two. Seer is Sentry's debugging agent, and Sentry used Claude Managed Agents to add a Claude agent beside it that writes the patch and opens the pull request (PR).

Anthropic says the work was built by a single engineer, in weeks instead of months. It lists Sentry among the customers already shipping agents in production on Claude Managed Agents, its suite of APIs that combines an agent harness with production infrastructure.